The served version of an organization-owned plugin, meaning the one members actually have, isn't always the newest version. Under a change announced on December 18, 2026, a Git-synced update can wait for its content scan, and members stay on their current version in the meantime. The change reaches organizations gradually. Any Plugins API code that treats the newest version as served should be updated.